**`web_search` and `web_fetch` by environment type**

`web_search` and `web_fetch` in Claude Managed Agents (beta) are restricted by the environment in one case out of three:

- `limited` environment: `allowed_hosts` bounds both tools, and with no entries neither returns a page or a search result.
- `unrestricted` environment: the environment places no limit on them.
- Self-hosted sandbox: likewise no limit on them.

Anthropic recommends setting `allowed_domains` (`allowedDomains` in Java and PHP, `AllowedDomains` in C# and Go) on both tools whichever type is used.